`sessions.archive`, and not `sessions.update`, is what Google Cloud IAM checks when a caller archives a session thread on Claude Models on Google Cloud (Anthropic managed). The permission applies to these routes:

```
POST /v1/sessions/{session_id}/archive
POST /v1/sessions/{session_id}/threads/{thread_id}/archive
```

The upper route archives the session as a whole, and the lower one archives a thread within it. The predefined role `roles/claude.viewer` does not include this permission.